Mei's team shares a plugin catalog through their repository's settings, and she also declared the same catalog in her personal settings. The team has decided to drop it, while she wants to keep using it herself.

In Claude Code, `claude plugin marketplace remove` accepts `--scope <scope>`, with `user`, `project` or `local`, to remove the marketplace's declaration from just one settings scope:

```bash
claude plugin marketplace remove your-marketplace --scope project
```

Leaving the flag off removes the declaration from every scope. Removal from the last declaring scope also uninstalls the marketplace's plugins, so Mei needs the flag; her user-scope declaration stays.

Pointing `--scope` at a settings file that doesn't declare the marketplace makes the command fail with a message such as `Marketplace 'your-marketplace' is not declared in project settings. Omit --scope to remove it from all scopes.`